**Managing Cloud Storage HMAC keys through Claude Tag**

Listing, updating, or deleting HMAC keys has to go through the Cloud Storage JSON API, because XML API requests for HMAC keys are refused along with any Cloud Storage request that has a query parameter whose name contains `action`. Creating HMAC keys with the JSON API is refused too, as is `POST`, `PUT`, or `PATCH` on IAM or ACL settings. These limits (current behavior, may change) hold on Claude Tag's federated Google Cloud identities while **Block requests that mint new credentials** is on.